Scientists, informaticians and R&D leaders who want research intelligence built for their purpose, without stepping out of their workflow to get it, are the audience that one Claude marketplace listing names. That listing says such access comes from placing Benchling's scientific AI inside Claude, and the product it describes is the Benchling connector.